**From one dimension to four: how Anthropic built up its frontend prompt**

In "Improving frontend design through Skills" (November 12, 2025), Anthropic presents its design prompting for Claude as a progression.

**Starting point.** Anthropic approached design as a frontend engineer would, on the view that Claude executes better when aesthetic goals map to code it can write. Typography, animations, background effects and themes were identified as areas that translate cleanly.

**Stage one: fonts.** A prompt steering Claude toward more interesting typefaces brought significant improvement on its own. Anthropic added that the font mandate appeared to nudge the model into improving other parts of the design as well.

**Stage two: themes.** Fonts are a single dimension, so Anthropic turned to cohesion across the whole interface. Because Claude has, in Anthropic's words, "a rich understanding of popular themes," a well-known aesthetic can convey the intended look. The example prompt, tagged `<always_use_rpg_theme>`, asked for fantasy-inspired palettes, ornate borders, parchment textures and leather-bound styling, dramatic lighting, and medieval-inspired serif typography with embellished headers. It produced an RPG-themed UI.

**Stage three: one reusable prompt.** Specifying each dimension by hand is tedious, so Anthropic combined them into a general-purpose prompt of about 400 tokens, tagged `<frontend_aesthetics>`. It is compact enough to load without bloating context, even when loaded as a skill (a document of instructions that Claude reads on demand). Anthropic says it dramatically improves output across typography, color, motion and backgrounds. Its first sentence describes the problem to the model:

```
You tend to converge toward generic, "on distribution" outputs.
```